A systems administrator sees a sign-in warning on the build machine that keeps Claude Code reachable remotely. The terminal showing it is occupied by the running server, so she considers either killing the process or signing in from her own laptop.

Neither is the fix. The warning begins `Remote Control could not renew this computer's connection` and comes from the `claude remote-control` server, which couldn't renew its connection's credential with the claude.ai login. When the warning says to run `claude /login`, she opens another terminal on the machine running the server and enters:

```text
claude /login
```

She then signs in with her claude.ai account. Timing matters: if the server still can't sign in once the credential has expired, it prints an error containing `Poll: Authentication failed (401)` and stops.